Claude Haiku 5.5's long-prompt prices, the rates for prompts over 100,000 tokens, apply to the agreements in Anthropic's legal summarization estimate. Each agreement there has 300,000 characters, which works out to about 108,000 input tokens and so passes the limit. For any particular document, run token counting on the Claude API with the `claude-haiku-5-5` model to see which prices it falls under.